**Briefing: Reading the Numbers in Anthropic's SK Telecom Case Study**

Anthropic's case study of SK Telecom (SKT) reports five figures for the company's customer service work with Claude in Amazon Bedrock. Each is attached to a different subject or baseline, so they should be quoted separately.

1. **A 34% increase.** This figure concerns in-call assistance. Human agents rated the quality of the large language model (LLM) responses, and that rating rose by 34%.
2. **A 68% decrease.** The comparison here is between two models. In SKT's Telco fine-tuned model, the proportion of low-quality responses fell by 68% compared to the base model.
3. **Approximately 89%.** For post-call processing, the benchmark is people. Response quality is approximately 89% of that of human agents, which makes this a ratio to human work and not an improvement over an earlier system.
4. **From 3.3 to over 4.3.** This is the performance of SKT's Telco LLM. The case study credits the rise to SKT's integration of its in-house RAG model with Claude for end-to-end retrieval-augmented generation (RAG). Eric Davis, Head of AI Tech Collaboration Group at SKT, called the pairing "a killer combination."
5. **From 3.3 to mid-4s.** Agent evaluation scores for the Claude-powered solutions climbed across this range, and the case study says the result met SKT's rigorous standards for service deployment.

The last two figures share a starting point of 3.3 but end differently. "Over 4.3" is given for Telco LLM performance after the RAG integration, and "mid-4s" is given for agent evaluation scores. The case study does not name the Claude model version behind any of these results.